**Service account is granted, receiver still returns 403, and there's a proxy in between. How does the On-Call Kit explain that?**

The receiver is probably seeing the proxy's identity. The deploy-rollout triage reference in Anthropic's On-Call Kit (anthropics/oncall-kit) says to ask "what principal actually arrives?" and never "what did I configure?" A principal is the identity that a request presents to the receiver. When a caller authenticates through a forwarding proxy, the receiver sees the proxy's service identity, not the originator's. A grant that lists only the originator therefore leaves the arriving principal unauthorized, and the calls are rejected with 403. The reference's fictional webhook incident has exactly this root cause. Its rule is that identity through proxy chains is what the receiver's log says it is, so pull the receiver's auth log and read the identity there.